**Should the date filter go in a JSON body when I list Compliance API local sessions with curl?**

No. The list is a GET request and the filters are query parameters. With cURL, `-G` puts the `--data-urlencode` values into the URL's query string:

```bash
curl --fail-with-body -sS -G \
  "https://api.anthropic.com/v1/compliance/apps/sessions/local" \
  -H "x-api-key: $ANTHROPIC_COMPLIANCE_ACCESS_KEY" \
  -H "anthropic-version: 2026-10-21" \
  --data-urlencode "created_at.gte=2026-07-01T00:00:00Z" \
  --data-urlencode "limit=100"
```

This returns metadata for up to 100 local sessions (sessions run on users' machines) created at or after July 1, 2026, 00:00 UTC. The endpoint is for Claude Enterprise organizations, and the key must be a Compliance Access Key with the `read:compliance_user_data` scope.